Saving raw shared-screen frames to disk means writing the luminance plane and both chrominance planes, in Y, U, V order, to a binary file for every frame:

```cpp
if (m_writeToFile && m_outputFile.is_open()) {
    m_outputFile.write(yBuffer, ySize);
    m_outputFile.write(uBuffer, uvSize);
    m_outputFile.write(vBuffer, uvSize);
}
```

Here `m_outputFile` is a `std::ofstream` opened with `std::ios::binary`. It gets closed in two places, the `onRendererBeDestroyed()` callback and the class destructor. The code belongs to `ZoomSDKShareRendererDelegate`, the example delegate for the Zoom Meeting SDK for Windows in the partner-built Zoom plugin.